A bakery order-intake assistant is evaluated with several repeats per sample order. Its restart logic counts the lines in the results file and continues from that number. After a crash, one order had two rows for the same repeat, with a score from one Claude call attached to a transcript from another.

The resume key for a Claude app eval is (case, rep): the case together with its repetition. The runner should make resume idempotent at that key, checking each pair against the rows already in `results.jsonl`. A restart then skips exactly what has been written and never produces a duplicate-rep row whose score and transcript came from different calls. Harness failures must stay out of those slots and go to an errors sidecar, because resume would otherwise treat them as finished and never re-run them.